A portable profile of how a person writes, built from a handful of pieces that person really wrote, is the starting point for getting Claude to match their voice. The capture happens one time. The plugin that builds this profile is Idiolect, listed in the Claude marketplace.